**`addDirectories` and `removeDirectories` permission update entries**

`addDirectories` and `removeDirectories` are permission update entry types in Claude Code, returned in the `updatedPermissions` array when a `PermissionRequest` hook allows a request. The first adds working directories and the second removes them. Each takes two fields besides `type`: `directories`, an array of path strings, and `destination`, which chooses whether and where the change is saved.

```json
{
  "type": "addDirectories",
  "directories": ["/path/to/dir"],
  "destination": "session"
}
```